**Servers behind a gateway machine**

At Ines's university lab, the compute servers can't be reached directly. Researchers connect through an intermediate gateway machine first. One of them has been copying code to his laptop so that Claude can work on it, then copying the result back.

SSH remote sessions in Claude Desktop on third-party (3P), version 1.40609.0 or later, remove the copying: the Claude Code engine runs on the server while the interface stays on the laptop. An intermediate machine like the lab's gateway is called a jump host, and administrators can allow jump hosts for these sessions.

Ines also has to allow the compute servers in `sshHostAllowlist`, listing only hosts she trusts, and confirm that each has its own network route to the inference endpoint. When connecting, Claude Desktop applies the host's entry from the device's `~/.ssh/config`.